**`total_cost_usd` and `costUSD` are estimates**

`total_cost_usd` and `costUSD` are cost fields reported by the Claude Agent SDK in TypeScript and Python. Both hold client-side estimates, not authoritative billing data, and they can drift from the amount actually billed. Their intended uses are development insight and approximate budgeting, such as getting a rough idea of what an agent run costs while building it. They should not be used to bill end users, and they should not trigger financial decisions.